`capabilities.server_tools.web_search.supported` is a value that the Models API on Claude Platform reports for a model. It tells you whether that model accepts the web search tool, which gives Claude access to real-time web content. Reading it lets you confirm support ahead of time, before any request containing the tool is sent.